**How Enterprise Frontier Safeguards works for platforms on Amazon Bedrock**

Enterprise Frontier Safeguards (EFS) is an Anthropic offering under which retained prompts and responses are kept in storage controlled by the customer. A *platform* is a company that serves Claude to its own customers, who are called *end customers*. A platform that delivers Claude through Amazon Bedrock can offer EFS to those end customers, for the models that EFS covers.

The basic unit is the Bedrock project. Every end customer who uses EFS gets a separate project inside the platform's AWS account. The platform links that project to a *user profile*, which lives in the platform's Anthropic organization and tells Anthropic which end customer the project belongs to. Because of this pairing, Anthropic can isolate an issue involving one end customer from all the others.

It follows that EFS is switched on per project, and only for the projects of eligible end customers. The platform attests to eligibility one end customer at a time. Enabling EFS across the entire AWS account, or across the AWS Organization, defeats the isolation. It can also cause a 400 error on requests that do not name a linked project.

Storage and review go together. For each eligible end customer, the platform chooses who holds the S3 bucket and the KMS key, and that same party reviews Safety Cases. When the platform is the holder, the data lands in the platform's bucket and the platform does the reviewing. When the end customer is the holder, the data lands in their bucket and they review. An end customer who is not eligible for EFS has neither arrangement: their data is kept in Amazon's storage, and Amazon reviews the Safety Cases.